**Worked example: choosing connectors for a fundraising quarter**

A food bank uses Claude for nonprofits, Anthropic's offering that ties Claude to donor management platforms, foundation research databases and collaboration tools. Its development director has four jobs to finish. For the first three she picks a connector, a link between Claude and an outside platform; Claude reaches nonprofit platforms through the Model Context Protocol (MCP).

*Job 1: find foundations to approach.* This is grant planning, one of the common nonprofit uses of Claude. She chooses **Candid**, which searches foundations and nonprofits and returns detailed profiles, financials and grant data.

*Job 2: write thank-you messages to donors.* The food bank keeps its donors in Raiser's Edge NXT, so the **Blackbaud** connector fits. It gives Claude access to donor records, gift history and events, and supports personalized communications.

*Job 3: map other organizations working on hunger.* For this landscape analysis she uses **Benevity**, whose database of validated nonprofits is meant for cause discovery and research.

Her files, mail and task lists live in general-purpose tools. Connectors also exist for Google Drive, Gmail, Microsoft 365, Asana, Slack and HubSpot, and the connector directory lists everything available.

*Job 4: prepare staff.* She assigns the AI fluency for nonprofits course, which addresses responsible adoption, practical examples and organizational implementation, and awards a shareable badge on completion. The use case library gives her ideas for next quarter: program design and evaluation, AI policy templates, and data visualization and reporting.